The owner of a vineyard agrees to let Claude process wine club orders in her desktop sales program, on one condition: during the trial she approves every step herself.

A `confirm` callback on the computer toolset does this. The toolset is in beta in the TypeScript and Python SDKs, and the developer's driver, `MyDesktop`, subclasses `BetaAbstractComputerToolset20260801`:

```typescript
const desktop = new MyDesktop(display, {
  confirm: (ctx) => askUser(`Allow the "${ctx.member}" tool?`)
});
```

`ctx.member` holds the tool's name, and `askUser` is a function the developer writes to prompt a person. Written this way, the callback asks before every call the driver runs. The SDK itself asks no one and runs each call that `confirm` approves. The callback receives the tool and its input, not the screen.

The sales computer is not a throwaway machine, so the developer should read the computer toolset's safety steps, which begin with isolating the desktop, before running the driver there.